**PHI in an EFS workspace: allowed or not?**

Not allowed. Enterprise Frontier Safeguards (EFS) is not a HIPAA-eligible service, and your Business Associate Agreement (BAA) with Anthropic does not cover it. Do not send protected health information (PHI), meaning individually identifiable health information, to a workspace that uses EFS.

EFS ZDR (zero data retention), which is in beta, and HIPAA readiness are separate data handling arrangements for the Claude API. If your organization handles PHI, HIPAA readiness is the arrangement to use. It requires a signed BAA and a HIPAA-enabled organization, and it applies only to eligible features. You do not also need ZDR on top of it.